The plugin object in a Claude Enterprise Plugins API list response sits in the `data` array, next to a `page_`-prefixed `next_page` token. This excerpt shows selected fields of one example plugin:

```json
{
  "owner": { "type": "organization" },
  "marketplace_id": "marketplace_01Lp8uM5qS1yG6tV3aW4kQ7r",
  "created_by": { "type": "api_actor", "api_key_id": "apikey_01Nq9vN6rT2zH7uW4bX5mR8s" },
  "organization_installation_preference": "available",
  "organization_installation_preference_inherited": true,
  "content_scan": { "status": "completed", "assessment": "pass", "reason": null },
  "reach": "remote"
}
```

Its `components` array lists one entry of type `skill` and one of type `mcp_server`, and a component's `description` can be `null`.